**I was under the impression that Claude Cowork is desktop only. My teammate says she can use it from her phone. Which of us has it right?**

Your teammate does. Claude Cowork can be used in three places: on the web, on desktop, and on mobile. Desktop is a valid way to use it, so your impression was partly correct, but it isn't the only one.

If you are away from your computer, mobile is an option for Claude Cowork, and the web is available as well. Describing Cowork as a desktop-only feature leaves out two of the three platforms where it works.